**Meeting info getters on `ZoomMtg` (Zoom Meeting SDK Web Client View)**

`ZoomMtg.getCurrentUser`, `ZoomMtg.getAttendeeslist`, `ZoomMtg.getCurrentMeetingInfo` and `ZoomMtg.getWebSDKVersion` read information in the Zoom Meeting SDK Web Client View, whose API is callback-based. `getCurrentUser` returns the user to its `success` callback at `res.result.currentUser`. `getAttendeeslist({})` gets all attendees and is spelled with a lowercase "l" in "list". The other two pass the meeting info and the SDK version to their `success` callbacks.

```javascript
ZoomMtg.getCurrentUser({
  success: (res) => console.log(res.result.currentUser)
});

ZoomMtg.getAttendeeslist({});

ZoomMtg.getCurrentMeetingInfo({
  success: (res) => console.log(res)
});

ZoomMtg.getWebSDKVersion({
  success: (version) => console.log(version)
});
```